**Telemetry export failures in Claude Desktop 3P**

The telemetry export in Claude Desktop on third-party (3P) fails quietly. If the organization's OpenTelemetry collector refuses requests or can't be reached, the app keeps working and drops the affected telemetry batches. No error appears, with one exception: a user who sends a rating of a reply does see an error, because the rating fails.